**Validation and records for MCP hard-freeze corrections**

A hard-freeze correction is a change to the Model Context Protocol (MCP) specification in the last month before release. SEP-3398, a process proposal accepted 2026-10-14, requires review from affected implementation maintainers plus relevant regression and conformance checks. Where observable protocol behavior changes, the applicable conformance coverage is updated. Approval and validation must both be complete before merging. The vote, decision, validation results, and any changed implementation guidance are recorded, affected SDK maintainers are notified, and the SDK readiness summary and release notes are updated.